**Q: Our members use the Enterprise Admin Console sign-in for Claude for M365. We see `user.email` on spans but never `organization.id`. Misconfigured?**

No. Both belong to the OpenTelemetry span attributes marked "Claude sign-in only", which the add-in sends only when users sign in with a Claude account or a Claude for Government sign-in. Members who sign in through the Enterprise Admin Console get three of them, `user.email`, `user.bucket`, and `user.account_uuid`, and no other attribute with that mark. That excludes `organization.id`, `org.rate_limit_tier`, and `org.type`.

One more exception applies: Claude for Government sign-ins never get `org.rate_limit_tier`, the subscription tier.